**Giving LlamaIndex a Claude API key**

Calling Claude from LlamaIndex requires a Claude API key. In the Claude Cookbook's Python notebook on `RouterQueryEngine`, published March 1, 2024, the key is not passed as an argument when the Anthropic LLM object is created. It is placed in the process environment beforehand, under the name `ANTHROPIC_API_KEY`, by writing to `os.environ`:

```python
import os
from llama_index.llms.anthropic import Anthropic

os.environ["ANTHROPIC_API_KEY"] = "YOUR Claude API KEY"
llm = Anthropic(model="claude-opus-5-5")
```